**Where batch operations live in the Claude API Rust SDK**

A Rust program that submits many Claude prompts as one batch needs to create it, check on it, read what came back and perhaps call it off. All four jobs belong to the Message Batches API, and the Rust SDK groups them as `create`, `retrieve`, `results` and `cancel` on a single handle. That handle sits under the messages resource and comes from `client.messages().batches()`.

```rust
let batches = client.messages().batches();
let mut results = batches.results(&batch.id).await?;
```